**Recurring runs and spend tracking for Bedrock agents**

Starting sessions at set times and watching how much each session consumes both happen outside the agent service when you use the Claude Managed Agents beta on Amazon Bedrock. Timed starts are handled by Amazon EventBridge Scheduler. Consumption is something your own application follows by reading every session's `usage` field (`Usage` in Go and C#). These approaches stand in for two features Amazon Bedrock lacks: scheduled deployments for the first need, and session budgets for the second.